Validation of a vault credential in Claude Managed Agents (beta) waits until session runtime. A vault credential is a third-party secret registered once and referenced by ID when sessions are created, and it is stored just as it was supplied. If the secret turns out to be invalid, the failure appears during the session as an authentication error or a downstream error. That error is emitted, and the session is not blocked from continuing.